A parent attending law school part time skipped the reading on hearsay and hopes to pick up the doctrine by quizzing herself until the answers stick. One card keeps coming up wrong. The flashcards skill in the law-student plugin of Anthropic's claude-for-legal repository states that it does not teach the rule, because cards are for drilling what a student has already studied.

When a card is consistently wrong, the skill treats the problem as upstream of the card rather than something more repetition will fix. It points her to two remedies: work through the concept with `/law-student:socratic-drill`, the plugin's Socratic questioning skill, or re-read the material the card came from. Each card's `Source` field names the outline section, casebook page or class note date to go back to.